**Q: I was browsing Anthropic's financial-services repo on GitHub and saw a skill called "teaser". What does it actually produce?**

The teaser skill belongs to the Investment Banking plugin in the anthropics/financial-services repository. It drafts anonymous one-page company teasers for sell-side M&A processes, meaning mergers and acquisitions work done on behalf of the seller. The teaser is a compelling summary of the business that does not reveal which company it is. Its purpose is to gauge how interested potential buyers are before they execute an NDA (non-disclosure agreement). The plugin also lists a matching command, `/teaser [company]`, described as "Anonymous one-page company teaser".